# Four misconceptions about retiring an MCP tunnel CA

These corrections apply to MCP tunnels in Claude Enterprise when a certificate authority (CA) is being replaced.

**"Revocation leaves time for installs to catch up."** It doesn't. Requests fail immediately on any install that still uses the revoked CA. They go on failing until an Owner adds that CA again or you replace it. For that reason, revocation waits for a passing tool-call test of the tunnel.

**"Deploying the new certificate ends the old one's service."** When you supplied the server certificate yourself, deployment is followed by a distinct step that stops the old certificate from being served. Helm installs get a rollout restart in each cluster. Docker Compose hosts need either a confirmed reload or containers created again. The tool-call test belongs after that step, when each install serves the new certificate.

**"Any reload message in the proxy log is proof."** On Docker Compose, you look at this output:

```bash
docker compose logs --since 1h mcp-proxy
```

The line `TLS certificate reloaded` counts only when its time is later than the moment you copied the new files to that host. An earlier entry within the hour doesn't qualify.

**"After revocation, the tunnel's Secrets can all be cleared."** The Secret cleanup belongs to the Helm procedure for a CA and key that you supplied, and its scope is narrow. In each cluster, remove the old CA's Secret by the name in your records, along with any new Secret that a repeated step left unused. Two Secrets stay: `mcp-tunnel`, and whichever one `certificates.caSecret` names.